Before clicking approve on anything, Helen, the Slack admin at a construction firm, wants to know what she's agreeing to. Slack is showing **Unapproved permissions requested** for the Claude app her crews already use, and she worries that approving will open up more than she intends.

For the app behind Claude Tag, the message means the permissions it requests have changed since her workspace approved it, and Slack requires a fresh approval for the additions. The consent screen, which appears after **Add to Slack** on Claude for Slack, lists each permission being added, so Helen can review exactly what she is granting before she approves. The approval applies only to the Claude app already installed in her workspace.